**Finding an MCP SDK issue that matches a contributor's experience**

Newcomers and people who already know an SDK's code are pointed to different issues in Model Context Protocol (MCP) SDK repositories. Someone new to the project should look for issues carrying the status `good first issue`, which flags work suited to newcomers. A person already familiar with the codebase is invited to contribute on issues with the status `help wanted`. Both names come from the fixed set of five status labels, one of which is picked per issue.